**Which agreements am I accepting on the AWS sign-up page for Claude Platform on AWS, and what follows once I tick the box?**

Three of them: Anthropic's End User License Agreement, the AWS Privacy Notice, and the AWS Customer Agreement. You reach that page by clicking **Sign up** on the **Claude Platform on AWS** service page in the AWS Console.

After you select the checkbox and click **Continue**, a **Sign-up in progress** banner appears. Stay on the page. AWS handles the AWS Marketplace subscription for you, which takes a few minutes, then redirects you automatically. If Anthropic has made your organization a private offer, the Console looks it up and prompts you to accept it in AWS Marketplace.